Vulnerabilities can sit in an application's source code or in the open source dependencies it relies on, and the Snyk Security plugin for Claude lists a separate scanning type for each case. For open source dependencies, detection is handled by Software Composition Analysis, abbreviated SCA. When source code needs analyzing for security vulnerabilities, the type that applies is Static Application Security Testing, or SAST.